Colleagues can start signing in to an internal tool with their Claude accounts without Anthropic first reviewing the app, and they can continue while a later change is being reviewed. Nobody outside your Claude Console organization gets in. This is how Sign in with Claude (beta) handles an app limited to your organization through **Who can link**. If you widen access afterward, members might be unable to sign in until Anthropic's approval.